A bookkeeping agent reconciles invoices through many tool calls. Each turn, its harness adds "double-check the currency" to the conversation, then removes that note before the next Claude API request to keep the history tidy. Removing it changes bytes in the earlier prompt, and since prompt caching is a prefix match, everything after that point is invalidated.

This inject-then-delete pattern has a cache-preserving alternative that needs no beta. Append the reminder as a text block after the `tool_result` blocks in the user message, and never delete it:

```json
{"type": "text", "text": "Double-check the currency."}
```

Earlier copies stay in the transcript, so each request remains an unchanged prefix of the next. On models that support mid-conversation system messages, the beta `mid-conversation-system-clear-at-2026-08-21` offers another route: a turn-scoped system message with `clear_at: "next_user_message"`, also left in the transcript.